**`TextBlockParam`**

`TextBlockParam` is the text content block of the Claude Messages API, used inside a message's `content` array. It has `type` set to `"text"` and a `text` string with a minimum length of 1 character. Two further fields are optional: `cache_control`, which creates a cache control breakpoint at the block, and `citations`, an array of citation objects.

```json
{"type": "text", "text": "Hello, Claude"}
```